**Got my dashboard from Claude, then realized I forgot something. Start over?**

No, just continue the conversation. Once Claude has created a spreadsheet dashboard, follow-up prompts can request new calculations, extra tabs or additional features, and you don't have to begin again from scratch. Suppose you want to know which unpaid invoices have been sitting too long. You could write: "Please add a column with the number of days since each invoice, so I can tell which pending payments are getting old." The same approach works for other improvements that occur to you only after you have seen the first version of the dashboard.